Someone asking about a tool that is not yet connected gets these instructions:

```
[Tool name] isn't currently connected. To add it:
1. Open your MCP settings
2. Add the [tool] MCP server configuration
3. Authenticate when prompted
```

After connection, later searches pick the tool up automatically. A person searching with few or no tools connected is instead shown the current list and pointed to MCP settings, with the note that "The more sources you connect, the more complete your search results." Both replies are prescribed for Claude by the source-management skill of Anthropic's Enterprise Search plugin.